`acf4766b` identifies the ML-DSA-65 signing key that Anthropic has published for the Access Transparency transparency log, a beta part of the Compliance API. The algorithm string is `ml_dsa_65`, and the SHA-256 fingerprint is `acf4766bb0f726acbfadbd97c1234eaafdc2ff8442dbc7e56f4b8ac8528d336a`. From 2027-02-05 it signs checkpoints, the log's signed commitments to its entries, alongside the ECDSA key `1dff5fe4`. Both keys sign from that date, so this is an addition beside the ECDSA key.